Before choosing a programming language for a warehouse inventory assistant, a developer wants to fire one request at Claude from the terminal on a new machine. He needs some proof of identity to send along and is unsure where to get it.

With cURL and Claude Models on Google Cloud (Google managed), the gcloud CLI can supply a token, and the order of steps matters. The token command relies on the login that the gcloud CLI keeps for itself, so he has to sign in to the CLI beforehand:

```bash
gcloud auth login
gcloud auth print-access-token
```

Running `gcloud init` in place of the first line also works. The SDK route differs: the Anthropic SDK client uses Application Default Credentials, which may need `gcloud auth application-default login`. For the cURL token, the step to complete is `gcloud auth login` or `gcloud init`.